**Q: Oxford Economics connector for Claude: one tool or several?**

Two. The Oxford Economics MCP connector, offered as a plugin in the Claude marketplace, comes with a tool called EconomicAnalysis and a tool called EconomicData. They split the work by the kind of answer wanted. EconomicAnalysis gives written, narrative answers based on Oxford Economics reports and research, while EconomicData returns numbers, meaning economic data and forecasts. These two are the only names under "Tools" in the marketplace listing, and each is written as a single word with two capital letters.